`session.error` events are how errors reach a client of Claude Managed Agents. They arrive in the session's event stream. The session status has no error value: it is always one of `rescheduling`, `running`, `idle` or `terminated`. Even `terminated` is not an error flag, because a session reaches it on completion as well as after an unrecoverable error. Error handling for a session therefore belongs in the code that reads the stream.